**Q: Our public Claude sign-in button won't be ready for a month. Should I still select connectors under "Include your connectors" when publishing the app?**

Leave them out for now. The Claude Console might display **Include your connectors** when you publish a Sign in with Claude (beta) OAuth app, and it submits up to 10 connectors whose servers use the app's client ID right after the app. Anthropic can then turn on the **Continue with Claude** dialog box as soon as it approves the app.

People who sign up that way need your button to sign in again, so include connectors only if you can show it to everyone as soon as the app's status is **Active**. If you do include them, test each connector on its test page first.